Finding a meal nearby, by searching and browsing restaurants and the dishes they offer, is the stated purpose of a plugin in the Claude marketplace. Its listing says that users can get food delivered to their doorstep from thousands of local and national restaurants, and invites them to "find the meal you crave." The plugin making this offer is Uber Eats.